**What Zoom's `drawWebView()` actually shows**

`drawWebView()` in the Zoom Apps SDK Layers API displays the app's own home URL, as configured in `zoomSdk.config()`. The content is an off-screen rendering of the app, and the URL is not something the call lets a developer choose. The partner-built Zoom plugin's Layers API reference, kept in Anthropic's knowledge-work-plugins repository, adds a limit: each rendering context gets only one webview, and multiple webviews are not supported.